**Is there a way to know what folder my Skill's files end up under when they're mounted, or what a downloaded copy will be called? I'm using the Claude API.**

Look at the `name` field of the `SkillVersion` object, which Create Skill Version (`POST /v1/skills/{skill_id}/versions`) returns. That field holds the Skill's kebab-case slug, and the slug answers both questions. It's the top-level directory of the Skill's mounted files, and it's the base name of a downloaded archive. The slug is immutable: it was set at creation from the first upload's SKILL.md frontmatter `name` (or its enclosing directory), and later uploads must resolve to the same value. The directory name and archive base name therefore stay the same from one version to the next.